**Manifest merging from a top-level `SKILL.md`**

Manifest merging happens in a Claude Enterprise Plugins API upload when a top-level `SKILL.md` has frontmatter that declares plugin components under a manifest key such as `commands` or `mcpServers`. The server merges those keys into the plugin's manifest, which the upload provides at `.claude-plugin/plugin.json`. `hooks` are the exception and stay with the skill. Wherever both files set a value, `plugin.json` wins.